Tomasz wants a small helper in his Python claims app that researches one question with a couple of tools and reports back briefly, away from the main conversation.

On the Claude API, that helper is a subagent: a function running its own tool loop through the Anthropic Python SDK. Here `HAIKU` holds a Haiku model string, `TOOLS` is his tool list, and `run_tool` is his own tool executor.

```python
import anthropic
client = anthropic.Anthropic()

def subagent(task, tool_names, *, model=HAIKU, max_turns=3):
    sub_tools = [t for t in TOOLS if t["name"] in tool_names]
    messages = [{"role": "user", "content": task}]
    for _ in range(max_turns):
        r = client.messages.create(
            model=model,
            max_tokens=512,
            system="You are a claims sub-adjuster. Use the tools to gather what "
            "you need, then answer the task in one terse line.",
            tools=sub_tools,
            messages=messages,
        )
        messages.append({"role": "assistant", "content": r.content})
        calls = [b for b in r.content if b.type == "tool_use"]
        if not calls:
            text = next((b.text for b in r.content if b.type == "text"), "")
            return text.strip()
        messages.append({"role": "user", "content": [
            {"type": "tool_result", "tool_use_id": tu.id,
             "content": run_tool(tu.name, tu.input)}
            for tu in calls
        ]})
    return "(max_turns)"
```

The function keeps only the named tools and appends the assistant content each turn. It returns the text once no `tool_use` blocks appear. Otherwise it sends `tool_result` blocks with matching `tool_use_id` values, stopping at `max_turns`.